**Q: We're moving from PagerDuty to Opsgenie next quarter. I assume that means rewriting the Claude instruction files in Anthropic's On-Call Kit?**

No, none of them change. The kit's skills (markdown files that each tell Claude how to do one job) never name a specific vendor. They refer to capabilities: the metrics source, the log store, the pager, the code host.

One generated file, `STACK.md`, maps each capability to the tool your channel actually has connected. Each such line is called a capability binding, for example "metrics" mapped to "Grafana". Because the vendor is named in that mapping and not in the skills, swapping PagerDuty for Opsgenie, or Datadog for Grafana, leaves every skill as it was.